**I switched off dynamic workflows in the Claude Code admin settings, so nobody in the org can run them. Yet a developer on our LLM gateway just did. How?**

The toggle on the Claude Code admin settings page (claude.ai/admin-settings/claude-code) doesn't reach sessions where `ANTHROPIC_BASE_URL` points at an LLM gateway. Developers in those sessions can still run dynamic workflows even though you turned them off there.

To close the gap, use a managed settings file or MDM policy. Setting `disableWorkflows` to `true` keeps workflows off. Setting `allowedProviders` to `["anthropic"]` blocks gateways, and requires Claude Code v2.1.285 or later. That second option also makes Claude Code refuse sessions on cloud providers such as Amazon Bedrock.